Anthropic's official marketing email addresses, which end in anthropic.com or claude.com, are outbound only. They exist to send marketing communications to recipients, and their inboxes are unmonitored. Because nobody watches those inboxes, the addresses are not a channel for asking Anthropic a question, reporting a problem or requesting help.